Two login servers, one question: a developer at a semiconductor-equipment maker wants to know how the proxy of a Claude Enterprise MCP tunnel comes to trust each `https://` route. Production's certificate comes from a public certificate authority (CA), while the lab's comes from a private CA that nobody added to the proxy's image.

Production needs this setting, which also covers a CA that was added to the image:

```yaml
upstream:
  tls:
    include_system_cas: true
```

The lab falls under the other rule. Its CA goes into a bundle mounted in the proxy's container, and `upstream.tls.ca_file` is set to that bundle. If the bundle already holds CAs, they stay in it, since all routes share the proxy settings. The changes are made under `gateway.config` in chart values, or in `config/mcp-proxy.yaml` on Docker Compose.